The **Create key** button on the API keys page of the Claude Console can be missing or disabled. Two causes are possible: your role might not allow creating a Developer API key, or an organization admin might have turned off key creation. A role that permits key creation is a prerequisite for making this key, which is the secret that lets code call Claude.